**Q: Dropdown menus keep defeating my agent (Claude Opus 5.5, Claude API, computer use toolset). Fix?**

Tell it to use the keyboard. Certain interface elements, dropdowns and scrollbars among them, can be tricky for Claude to operate through mouse movements, and the recommended response is to prompt the model to use keyboard shortcuts. An instruction such as "For dropdowns, use the keyboard instead of the mouse" covers your case. In `computer_toolset_20260801`, key presses reach your application as calls to the `key` member tool:

```json
{
  "type": "tool_use",
  "id": "toolu_01Sb4g7TkY9wLu3pX6zM8eQc",
  "name": "key",
  "toolset_name": "computer",
  "input": { "text": "Tab", "repeat": 4 }
}
```

Try the same change if scrollbars start giving Opus 5.5 trouble.